**Ruby wrapper sets `stop_sequences`, a forced tool and `context_management` on every call. Which have to go for a summarize request?**

All three. An on-demand compaction request on the Claude API (beta, header `compact-2026-09-04`, parameter `"compaction": {"type": "summarize"}`) is rejected if it includes any of these output controls:

- `stop_sequences`
- `output_config.format`, written `output_config.format_` in the Ruby SDK
- a `tool_choice` of type `any` or `tool`

They would do nothing on a summarization call, so the API refuses them. Omit `context_management` too, since it can't be combined with on-demand compaction on one request. Have your wrapper strip these fields for the compaction call only, while keeping the conversation's system prompt and tools.